**Rate limit check before a production cutover to `claude-fable-5-2`**

Rate limits differ between Claude Opus 5 and Claude Fable 5.2 in two respects. First, they are separate: Claude Fable 5.2 doesn't share the limit that applies to Claude Opus 5. Second, the token limits for Claude Fable 5.2 are lower at each tier. Because of both differences, look up your organization's limits while production traffic still points at `claude-opus-5`, and switch it to `claude-fable-5-2` only after that check.